# Troubleshooting: an older Claude Opus or Sonnet model is no longer available

**Symptom.** An application built on Claude Opus 4.1, Claude Opus 4, Claude Sonnet 4.5 or Claude Sonnet 4 can't use that model on its platform.

**Cause.** These four models are retired, apart from specific cloud platforms. Prices below are base input / output rates per MTok (million tokens).

| Retired model | Platform exceptions | Context | Max output | Price |
| :-- | :-- | :-- | :-- | :-- |
| Claude Opus 4.1 | Claude Models on Google Cloud (Google managed), Bedrock | 200K | 32K | $15 / $75 |
| Claude Opus 4 | Claude Models on Google Cloud (Google managed) | 200K | 32K | $15 / $75 |
| Claude Sonnet 4.5 | Amazon Bedrock (bedrock-runtime) | 200K | 64K | $3 / $15 |
| Claude Sonnet 4 | Claude Models on Google Cloud (Google managed) | 200K | 64K | $3 / $15 |

**Check.** Compare your platform with the row for your exact version, because the exceptions differ between neighboring versions. Bedrock is an exception for Claude Opus 4.1 and not for Claude Opus 4. Google Cloud (Google managed) is the exception for Claude Sonnet 4 and not for Claude Sonnet 4.5.

**Fix.** Move to one of the latest models where possible. Claude Sonnet 5.6 costs $2 / $10 and Claude Opus 5.6 costs $4 / $20, both with a 1M-token context window and 128K max output.

Some intermediate versions carry no retired label. Claude Sonnet 5.5 and Claude Sonnet 5 cost $2 / $10, and Claude Sonnet 4.6 costs $3 / $15, all three with 1M context and 128K output. Claude Haiku 4.5 costs $1 / $5 and has the smaller limits of 200K context and 64K output.